A coding agent built on the Claude Agent SDK reaches your files through local paths set in `cwd` and `add_dirs` (`additionalDirectories` in TypeScript). Porting it to Claude Managed Agents (beta) changes two things. The files are uploaded or mounted as session resources in place of being referenced by local path. The built-in tools, although they are the same tools, run in the session sandbox and work against `/workspace`, not your filesystem. The entry in the agent's `tools` list that turns them on is `{"type": "agent_toolset_20260401"}`.